**`image_url_resigned`: what it does and does not mean**

`image_url_resigned` is a preserved thinking pattern on the Claude API, paired with the kind `media_content_changed`. It covers a URL-sourced image or document whose block changed, or whose bytes differ from the first fetch. Despite the name, a re-signed URL is not enough to cause it. The check compares bytes, not the URL string, so a rotated link serving identical content passes. URL re-signing and re-uploads are still the code paths to examine when the pattern appears.